**Worked example: two tools and an MCP server added to a support agent**

A support agent built on the Claude API runs on Claude Sonnet 5.6, a model with preserved thinking. Its first request declares every tool known at that point. One of them, `search_tickets`, is meant for later, so it carries `defer_loading: true`. A deferred tool is absent from Claude's context, and from the prefix check that validates earlier thinking, until a message or tool search result refers to it.

Some turns in, the application wants to enable ticket search and also learns of a weather tool. A single system message does both:

```json
{
  "role": "system",
  "content": [
    {
      "type": "tool_addition",
      "tool": { "type": "tool_reference", "name": "search_tickets" }
    },
    {
      "type": "tool_addition",
      "tool": {
        "type": "tool_definition",
        "definition": {
          "name": "get_weather",
          "description": "Get the current weather in a city.",
          "input_schema": {
            "type": "object",
            "properties": { "city": { "type": "string" } },
            "required": ["city"]
          }
        }
      }
    }
  ]
}
```

The `tool_reference` block points by name at a tool that was declared earlier. Alone, it would work under the beta header `inline-tools-2026-09-15` or `mid-conversation-tool-changes-2026-07-01`. The `tool_definition` block introduces a new tool, which makes `inline-tools-2026-09-15` required for this message.

From here on, a message refers to `search_tickets`. Before this point its entry in `tools` could be updated or removed freely, but now either action counts as a change, as does toggling its `defer_loading` setting.

Later still, the agent connects an MCP server through the MCP connector. Another `tool_addition` block defines its `mcp_toolset`, and the request sends `inline-tools-2026-09-15` alongside `mcp-client-2026-09-15` or `mcp-client-2026-11-21`.